Raj, an enterprise seller, worries that he will walk into a meeting unaware that the customer announced layoffs or a funding round last week.

The call-prep skill in the Common Room plugin for Claude includes a recency check for this. Common Room data drives the prep, and web search only adds recency, so the check runs after the Common Room research and looks for anything newer than that data. Claude runs two kinds of search:

```
"[company name]" news
"[full name]" "[company name]"
```

The first covers the last 14 days and looks for funding, launches, leadership changes, layoffs and partnerships. The second looks for each attendee's recent articles, posts, talks or podcasts. A significant item, such as a new round or a major hire, goes into the Signal Highlights part of Raj's briefing. The rest is mentioned briefly.